The Confluence v2 content properties endpoints, which manage arbitrary JSON attached to content, repeat the page pattern for other resources. According to the confluence-api skill in Anthropic's claude-tag-plugins repository, the pattern applies under `/blogposts/`, `/comments/`, `/attachments/`, `/spaces/`, `/custom-content/`, `/whiteboards/` and `/databases/`. The `/comments/` path covers both footer and inline comments. The page pattern itself is:

```
GET/POST       /api/v2/pages/{id}/properties
GET/PUT/DELETE /api/v2/pages/{id}/properties/{propId}
```